**Q: What is the CLA.md file in anthropics/anthropic-sdk-rust, and who is it with?**

CLA.md in the GitHub repository anthropics/anthropic-sdk-rust holds the Individual Contributor License Agreement ("Agreement") v2.2 for the Anthropic SDK for Rust project. A Contributor License Agreement, abbreviated CLA, sets the intellectual property terms under which people contribute work to a project. The other party is Anthropic, PBC, which owns and manages the Anthropic SDK for Rust. Throughout the text, Anthropic, PBC is referred to as "the Company" and the SDK as "the Project," so a clause granting rights to "the Company" is granting them to Anthropic, PBC.